A partner at a small advisory firm has met a business owner who is deciding where to place her savings. She has asked for something in writing: how the firm invests, what it would do with her money, what she might expect, and what it costs. The Meeting Prep Agent plugin in the Claude marketplace on claude.com has a component named investment-proposal that fits the request.

investment-proposal creates professional investment proposals for prospective clients. A proposal covers the firm's approach, the proposed allocation, expected outcomes and the fee structure, which correspond to the owner's four questions. The component is meant for use when pitching new clients, as the partner is doing here.